**A 403 when deleting a pending invite**

A request to delete a pending organization invite through the Claude API may fail with one of the general HTTP errors that any method can return. Beyond those, the beta Delete Invite endpoint lists one error code of its own, sent with HTTP status 403. That code is `sandbox_egress_restricted`, and it is found at `error.details.error_code` in the response body.